**Q: On-call runbook entry: a Claude Messages API call with `inference_geo` starts returning 400. What should the checklist cover?**

Two conditions related to the parameter produce a 400, so check both.

1. **The model.** `inference_geo` is supported on Claude 4.6 and later models. A request that sends it to an earlier model is rejected with a 400 error, so look for a recent change to the `model` value.
2. **The workspace's allowed list.** Each workspace has an `allowed_inference_geos` setting that restricts which geos it can use. A request naming a geo outside that list also gets a 400, even on a supported model such as `claude-opus-5-6`.

For the first case, switch to a supported model or drop the parameter. For the second, request an allowed geo or have the list changed in the Claude Console or through the Admin API.